**Uploading a fix or reverting leaves the file in place**

Uploading a fix and reverting both leave a file or sensitive information inside a Claude Team or Enterprise organization's plugin, because every version is kept. Removal requires deleting the plugin and adding it again. If the plugin's folder is or was inside another plugin's folder, the outer plugin gets the same treatment afterward, since its versions include the inner plugin's files. When the file contained a password or key, changing that credential comes first, as people may already have a copy.